# Worked example: limiting what Claude Desktop sessions can reach

An administrator runs a third-party (3P) deployment of Claude Desktop and has three goals: only company-provided MCP servers should connect, a browser should be available with control over sites, and scheduled tasks should re-confirm tool approvals monthly.

**Goal 1: no MCP servers from other plugins.** The key `allowedPluginMcpServers`, added in v2.2553.0 (2026-09-17), admits only plugin MCP servers whose URL matches one of its entries, across Cowork, Chat and Code sessions. An empty list admits none. `managedMcpServers` and organization plugins are allowed on top of the list, and the filter applies even when `managedMcpServers` has no entries. With the key set, the app also no longer starts plugin MCP servers on the device, unless they come from organization plugins. The administrator can author the empty list in the Setup window, which gained that ability in the same release for this key and for `allowedWorkspaceFolders`.

**Goal 2: a controlled browser.** v2.2553.0 also added `builtinBrowserEnabled`, which offers a built-in browser in Cowork and Code sessions. Which sites Claude may open there is decided by `builtinBrowserDefaultDomainPolicy`, `builtinBrowserAllowedDomains` and `builtinBrowserBlockedDomains`.

**Goal 3: approvals that expire.** v2.7032.0 (2026-09-22) added `mcpScheduledTaskApprovalLifetimeDays`. It sets how many days a Cowork or Code tab scheduled task may reuse a lasting MCP-tool approval. Users are offered the lasting option even with persistent tool approvals off, and `0` would remove it.

Goals 1 and 3 produce these lines:

```
allowedPluginMcpServers: []
mcpScheduledTaskApprovalLifetimeDays: 30
```